**The "Managed settings require approval" prompt**

**Managed settings require approval** is a prompt Claude Code shows when a Claude for Government organization's settings include items that Claude Code asks users to approve, such as a Telemetry endpoint. It appears the first time and whenever those settings change. Choosing **No** exits Claude Code. Unattended runs such as `claude -p` apply the settings without prompting. Claude Code is in early access in Claude for Government.